**Q: Is the Zoom Cobrowse SDK billed as a flat fee per support agent?**

Not according to the customer support co-browsing guide in the partner-built Zoom plugin (GitHub repository anthropics/knowledge-work-plugins). The guide describes Zoom SDK pricing as pay per cobrowse minute, where cobrowsing is a session in which an agent views and assists a customer's browser in real time. It also states that SDK Universal Credits are required.

For pricing details, the guide points to Zoom's page at zoom.us/pricing/sdk. Its own cost estimate follows the same per-minute logic, since it multiplies the number of sessions per day by their average length to get a daily total of minutes.